# Continuing a long Claude response when working in batches

A long response from Claude can be continued in a later request through Resumable Messages, a beta feature, and that ability is available for batched work too. Most beta features can be included in batch requests. A developer who also wants to change the server timeout cannot do so there: batch requests run with the default server timeout, so the beta parameter `server_timeout_minutes` is rejected with a validation error by the Message Batches API.